**Terraform never created this Slack channel's Claude setup, so it can't delete it, right?**

The channel had Claude Tag for months before I brought it under Terraform last week. I figure a destroy only touches things Terraform made itself.

**Answer:** Who set the channel up makes no difference. Destroying an `anthropic_beta_claude_tag_slack_channel` resource removes the channel from Claude Tag and deletes its settings, sessions, memory, and other Claude Tag data, even when Terraform didn't set the channel up. There is no undo, so those months of sessions and memory would be gone.

To back out of last week's change and keep the channel in Claude Tag, replace the resource block with a `removed` block that sets `destroy = false`. These resources call the Claude Tag API, a beta limited to Claude Enterprise organizations.